A data analyst at a grocery-delivery company starts a long task in a Claude chat at the office, then heads home and drops off the VPN. From her home Wi-Fi she can't get into the chat to redirect it, and she asks the internal tools developer whether the work has stopped.

It may still be running. Her company uses the Claude Enterprise IP allowlist, a beta feature that restricts covered apps to specific IP ranges. When a user becomes blocked while Claude is working on a task in a chat, the task can carry on for up to 24 hours. The user can neither open nor control the chat from outside the list. To see or steer the task, she has to connect through a listed network again. The developer should not treat a block as an immediate stop for work in progress.